Inside the `GET /v1/user_profiles/{id}` response, `oauth_connections.data` holds the user profile's connections to your Claude Platform OAuth app (beta). A connection is the record that ties a customer's Claude organization to the profile. The list comes back for every value of `connection_status.type`, that is `connected`, `disconnected` and `not_connected`. It contains at most 100 connections, and `truncated` is set when the list might be incomplete.